**Beyond individual regulators, does Rhizome AI have harmonized standards or anything on US reimbursement?**

Both appear in the datasets described on Rhizome AI's Claude Marketplace listing. Under international standards, Rhizome names five sources: ICH, IMDRF, PIC/S, ISO and GHWP. Under a category it calls US market access, it names three kinds of data: CMS coverage decisions, HCPCS codes and Part B drug pricing. These two categories sit in the main dataset list next to the FDA, EMA and EU, and other national authority material, and they are not among the additional databases that the listing sets aside for Enterprise accounts.